`MyDelegate` is the delegate class in the Zoom plugin's Raw Audio Capture example for the Zoom Video SDK on Windows. It derives from `IZoomVideoSDKDelegate`, creates an `AudioCapture` (the example's audio-writing class) in its constructor and deletes it in its destructor. Mixed audio callbacks are forwarded to `OnMixedAudio` and one-way audio callbacks to `OnUserAudio`. The example includes `zoom_video_sdk_delegate_interface.h` and uses the `USING_ZOOM_VIDEO_SDK_NAMESPACE` macro.

```cpp
class MyDelegate : public IZoomVideoSDKDelegate {
private:
    AudioCapture* m_audioCapture;
    
public:
    MyDelegate() {
        m_audioCapture = new AudioCapture("audio.pcm");
    }
    
    ~MyDelegate() {
        delete m_audioCapture;
    }
    
    void onMixedAudioRawDataReceived(AudioRawData* data) override {
        m_audioCapture->OnMixedAudio(data);
    }
    
    void onOneWayAudioRawDataReceived(AudioRawData* data,
                                       IZoomVideoSDKUser* user) override {
        m_audioCapture->OnUserAudio(data, user);
    }
    
    // ... other callbacks
};
```